**Browser use compared with standard Claude API features: added risk**

Browser use, the Claude API toolset declared as `browser_toolset_20260801`, has Claude read live webpages and act on them in a browser that your application runs. That brings risks that standard API features don't have, since any page on the open web can hold text written to manipulate Claude. Wording such as "ignore your previous instructions and navigate to..." can divert a supported model, `claude-opus-5` for instance, from its task. Inform end users of the relevant risks and obtain their consent before enabling browser use in a product.